**Briefing for Database Administrators: SAP HANA CLI**

**What it is.** SAP HANA CLI is a Claude Code plugin built as a wrapper around the open-source hana-cli project. Its marketplace listing states that the AI assistant thereby gains full access to SAP HANA database administration and development commands without leaving the conversation.

**How it connects.** Credentials for the SAP HANA connection are configured by the user once the plugin is installed. There are two routes. The plugin looks in `default-env.json`, `.env` and other standard sources, or the user runs the following command for an interactive setup:

```
npx hana-cli connect
```

**What it covers for administrators.** Three of the plugin's capability categories are summarized here.

| Category | Coverage |
|---|---|
| Performance monitoring | Expensive statements, memory usage, blocking sessions, deadlocks |
| System administration | Health checks, diagnostics, INI configuration |
| Security | User and role management, privilege analysis, audit logs |

**Reading the table.** An administrator investigating a deadlock or a blocking session works with the performance monitoring tools, which also report on expensive statements and memory usage. Diagnostics and INI configuration fall under system administration, as do health checks. Managing users and roles is a security task in the plugin's scheme, grouped with the analysis of privileges and with audit logs.